Having swapped a handoff for a tool call in a ticketing company's assistant, Dana wants numbers that show whether the system got better or worse, and she needs to know which earlier run to compare against.

Step 4 of the skill in Anthropic's single-agent-loop-kit repository starts the measurement by running the eval as the next variant. Dana writes `change.md` in the variant directory, with what changed on its first line. Then she compares against the last variant that was kept:

```bash
python3 <skill folder>/scripts/compare.py .claude/hillclimb/<flow> <last kept variant> <this variant>
```

This follows the kit's approach of scoring every change on the same eval before and after. The comparison table goes into the check-in, where the person decides whether to keep, fix or revert the change.